An equity research copilot on Claude Fable 5.1 carries roughly 100,000 tokens of filings in each chat. Its developer is pricing two features: new instructions partway through, and an effort toggle.

Anthropic's October 2026 Messages API test priced the prompt side of one request on a 101,000-token cached conversation, at list prices with the 5-minute cache:

| Change | Cost on Claude Fable 5.1 |
| --- | --- |
| System prompt edit | $1.26 |
| Mid-conversation system message | $0.026 |
| Top-level effort change | $1.02 |
| Per-message effort change | $0.025 |

The system prompt edit wrote all 101,000 tokens to the cache, and the top-level effort change wrote 81,000. The two cheap options read all 101,000. The developer should deliver new instructions as a system message and build the toggle on per-message effort.